A developer at an online chess academy built lessons on Zoom's ready-made video interface. Now the coaches want the app to react whenever a student enters the session, and the standard panels offer nothing for that. He would rather not rewrite the whole interface.

The Zoom plugin's pre-built video UI guide says that when the Zoom Video SDK UI Toolkit doesn't offer enough customization, developers can reach the SDK underneath it. `uitoolkit.getClient()` returns the raw Video SDK client, and `uitoolkit.on` listens to raw SDK events, of which the guide counts 80+. Its example uses `user-added`:

```javascript
const client = uitoolkit.getClient(); // Get raw Video SDK client
uitoolkit.on('user-added', (payload) => {
  // Listen to 80+ raw SDK events
});
```

He keeps the pre-built interface and puts his own logic inside the callback.